**Why an `@`-mention can be missing from Claude Code telemetry**

Suppose a developer types an `@`-mention in a Claude Code prompt and nothing about it reaches the OpenTelemetry backend. This is expected in several cases. If permission was denied, the file was too large, the mention became a PDF reference attachment, or a directory listing failed, Claude Code exits early and writes no log record. These cases are examples of early exits that skip logging. The record that Claude Code otherwise writes when it resolves a mention is the event named `claude_code.at_mention`.